Design system import brings a brand's styles, fonts and components into Claude Design, the feature in which Claude generates designs on a canvas from a conversation, so that Claude builds with them. The import is only as good as what it is taken from. A messy codebase or an incomplete file will show up in the output. This is a known limitation, and the related tip for best results is to import a complete design system.